To keep URLs tidy, an engineer on a code-review tool plans to pull the token out of Anthropic's Verification Portal enrollment link, store it, and reassemble the address later in the front end.

That plan depends on a format that can change. The link, which lets an end customer connect its user profile to its Anthropic organization, should be passed on exactly as the Claude API returns it: no parsing, and no hand-built version. A call to `POST /v1/user_profiles/{id}/action_urls` responds like this:

```json
{
  "type": "user_profile_action_url",
  "url": "https://portal.anthropic.com/enroll?enrollment_token=...",
  "expires_at": "2026-03-15T11:00:00Z"
}
```

The `type` field identifies the object as `user_profile_action_url`, `url` holds the complete link, and `expires_at` gives the time it stops working. The front end can use `url` whole as the destination and show `expires_at` so the customer knows the deadline.